Entering `*.gov` or `intranet` to open network access for Claude's tools has no effect in Claude Desktop, which skips wildcards for a top-level domain and names that contain no dot. A Claude for Government administrator should spell out every full domain and add a wildcard for its subdomains, so that `example.gov` is paired with `*.example.gov`. This guidance applies to entries in the **Allowed network hosts** setting on the **Config** page.